**Is MCP Inspector load testing limited to a single session?**

I assumed the Inspector can only push traffic through one session. What about many sessions, sessions coming and going, or notifications to several subscribers?

The MCP Inspector has flag groups for all three cases:

| Case | Flags |
| - | - |
| Multiple sessions | `--load-connections` |
| Session churn | `--load-churn`, `--load-churn-calls` |
| Notification fan-out | `--load-subscribe`, `--load-subscribers`, `--load-subscribe-wait` |

Each of these flags requires `--load`. Keep in mind that certain pairs of `--load-*` flags cannot be used together; in the CLI, such a pair exits `1` with the envelope `code` `load_flag_conflict`.